# The cost and speed tradeoff of Claude Code fast mode

Claude Code offers two controls that shorten the wait for a response, and they give up different things. Fast mode, toggled with `/fast` on supported models, lowers latency and raises cost while leaving model quality the same. A lower effort level speeds things up by cutting thinking time, which can reduce quality on complex tasks. Nothing prevents using both, and on straightforward tasks the combination gives maximum speed.

The extra cost of fast mode has two parts. The first is the rate: each token is priced higher than at standard speed. That rate is flat across the full 1M token context window, so it doesn't change as the context fills.

The second part is the price of switching. Fast mode and standard speed keep separate caches. When you enable fast mode for the first time in a conversation, everything exchanged so far is billed as a cache write at fast mode pricing. Turning it on before the first prompt keeps this charge at its smallest, while turning it on after a long exchange bills that whole history. Each later switch bills part or all of the conversation again, so repeated toggling adds up.

These properties point to where fast mode belongs. It suits interactive work in which response latency matters more than cost: rapid iteration on code changes, live debugging sessions, and time-sensitive work with tight deadlines. Standard mode is the better fit for long autonomous tasks where speed matters less, for batch processing and CI/CD pipelines, and for workloads that are sensitive to cost.